When someone first asks about Wander, the Wander.md plugin in the Claude marketplace has a component intended for that situation. By the listing's account, it shows which vaults the connection can see, proposes a new vault if none exists, and explains how writes and undo work. This introductory component is called wander-onboarding.